A beekeeping advisor reads hive inspection notes and asks Claude Sonnet 5.6 whether a colony should be split. Its developer wants the reasoning to scroll past line by line during the wait, and opens a ticket titled "find the flag for live reasoning."

That flag doesn't exist. A `thinking` block is the part of a Claude API response that holds Claude's reasoning, and with `display: "summarized"` it contains a summary of that reasoning. On Claude Opus 5.6 and Claude Sonnet 5.6, the summary for each block is delivered after the reasoning in that block has finished, and no request setting makes it stream earlier.

The ticket can be rewritten around two alternatives. Thinking titles, requested with `display: "titles"`, show what Claude is working on. A beta token estimate, enabled by the `thinking-token-count-2026-05-13` beta header, shows how much it has thought.